If the terminal has stopped tracking new activity in a Claude Managed Agents session just after you looked at older messages, the scroll itself is the cause. Moving up through the transcript pauses live following in the terminal view of `ant beta:sessions connect` (`ant` CLI version 1.32.0 or later), where Page Up and Page Down do the scrolling. The key that starts following again is End.